**Subject, signoff and budget cadence in oc-status**

The oc-status skill in Anthropic's litigation-legal plugin (anthropics/claude-for-legal) fills several parts of its status emails to outside counsel from the plugin's `CLAUDE.md` configuration file. The subject line follows the house convention in the outside counsel directive style, with this fallback:

```
[Matter: [matter name]] — Weekly status update
```

The signoff, consisting of name, role and contact, uses the signer default for outside counsel directives. The budget cadence, whether monthly, quarterly or on-request, follows the budget posture recorded in the same file.